**Finished steps are charged, the cut reply isn't**

A customer may see a charge for a Claude API request that ended in a billing error. That happens in Claude Platform OAuth linked billing (beta) when the request got through a whole step first, for instance the turn that Claude takes ahead of a web search; the cost of that step falls to the customer. The portion that was cut off is billed to no one. This split applies to replies ended by `linked_organization_billing_unavailable`.